"Do I have to pin the API version on every call?" asks a developer who is adding Claude to a ferry-timetable assistant with the Anthropic TypeScript SDK. The code has no version string anywhere, and that looks like an omission.

Nothing is missing. The SDK sends the `anthropic-version` header automatically, set to the API version for the SDK's major version. If a request truly needs another value, the second argument of `client.messages.create()` can override it:

```typescript
const client = new Anthropic();

const message = await client.messages.create(
  {
    max_tokens: 1024,
    messages: [{ role: "user", content: "Hello, Claude" }],
    model: "claude-opus-5-6"
  },
  { headers: { "anthropic-version": "My-Custom-Value" } }
);
```

The override carries a risk: it might result in incorrect types and other unexpected or undefined behavior in the SDK. The ferry assistant has no reason to replace the header, so it keeps the default.